**Q: How fast should a retailer show AI results to staff?**

A: Within 30-60 days. Anthropic's Enterprise AI Transformation Guide for Retail recommends demonstrating quick wins in that window rather than asking employees for multi-year faith. The advice is one of several ways the guide proposes to address skepticism among retail professionals, which it calls legitimate given earlier technology initiatives that added burden instead of making work easier, such as e-commerce platform migrations that disrupted peak-season sales. The guide pairs the 30-60 day quick wins with other commitments, including measuring actual impact on customer experience and sales and sunsetting AI applications that don't deliver on their value proposition.